How a client library serializes empty fields matters for server-side fallback, the Claude API beta that retries refused requests on other models. The SDK leaves unset fields out of the body, which is safe. A library that emits them explicitly as empty values wipes settings such as `thinking` and `speed` from every `fallbacks` entry under `server-side-fallback-2026-07-01`, and each attempt then runs on its model's default, not the request's value. The value responsible is `null`. It has no such effect on `max_tokens`, or under `server-side-fallback-2026-06-01`; in those cases it counts as not set.